# How to recover when Claude Code can't start or pull a cloud session

A cloud session runs Claude Code in a sandboxed VM under a cloud environment. Working with one from your terminal depends on requests to Anthropic's servers, and three messages report a failed read.

**1. The environments list can't be read.** Claude Code asks for your cloud environments list at several points, including when you create a cloud session from the CLI and when you run `/remote-env`. An unreadable answer produces a message that begins in one of these ways:

```text
The cloud environments service returned an empty response (HTTP 200 with no body).
The cloud environments service returned a response in an unexpected format (HTTP 200 with a non-JSON body).
The cloud environments service returned a response in an unexpected format (HTTP 200 without a usable environments list).
```

The condition is usually temporary. Repeat the action, because each attempt requests the list again. When the message persists, look for active incidents at status.claude.com.

**2. The history can't be read.** After `claude --teleport`, `/teleport`, or picking the session in the `/tasks` list, all of which pull a cloud session into your terminal, you may see:

```text
Failed to fetch session from Sessions API: Failed to fetch session logs
```

The session was found, but its conversation history could not be read, so Claude Code left it unopened. Run the same teleport again, and report the problem if the failure repeats.

**3. The history comes back as not found.** A message starting `Couldn't load the history of cloud session` includes a link to the session. Open that link in your browser. If the session opens there and the teleport fails this way again, report the problem.